**Lab exercise: reach an `env_...` ID with the Anthropic PHP SDK**

The goal of this exercise is to create a Claude Managed Agents environment from an empty PHP project and then work out what is still missing before a session (one run of an agent in an environment) can start. Managed Agents is under the client's `beta` property.

**Step 1.** Install the SDK together with Guzzle, and make sure that the SDK is version 1.0.0 or newer, which Anthropic's Managed Agents examples for PHP need.

```bash
composer require "anthropic-ai/sdk" "guzzlehttp/guzzle"
```

**Step 2.** Provide credentials in one of three ways: set `ANTHROPIC_API_KEY`, set `ANTHROPIC_AUTH_TOKEN`, or run `ant auth login` to create a profile. The argument-free client picks them up.

**Step 3.** Write the call, passing `name` and `config` as named arguments.

```php
use Anthropic\Client;

$client = new Client();

$environment = $client->beta->environments->create(
    name: 'lab-env',
    config: ['type' => 'cloud', 'networking' => ['type' => 'limited', 'allow_package_managers' => true, 'allow_mcp_servers' => true]],
);
echo "Environment ID: {$environment->id}\n";
```

**Questions and answers.**

1. *What does the printed ID look like?* It begins with `env_`.
2. *How are the keys inside `config` spelled?* In snake_case, as in `allow_mcp_servers`. The key `type` occurs twice: `'cloud'` at the top level and `'limited'` inside `networking`.
3. *Can `$client->beta->sessions->create` be called now?* Not yet. An existing agent is a precondition for any session, so `$client->beta->agents->create()` has to run beforehand.